**Which request options are safe to assert on in a wrapper test under anthropic 1.x?**

Our thin Python wrapper forwards keyword arguments to `messages.create()`. The only coverage for that forwarding checks `temperature` and `top_p`, which 1.x refuses with a `TypeError`. I don't want to lose the coverage.

**Answer:** Keep the test and change what it sends. The forwarding logic is still worth verifying, and several Messages parameters remain valid in the `anthropic` Python SDK 1.x: `stop_sequences`, `metadata`, `service_tier` and `max_tokens`. Swap one or more of those in for `temperature`, `top_p` or `top_k`, then assert that they pass through. For instance, call the wrapper with `max_tokens=256` and check that the same value reaches the request. The test stays meaningful on 1.x without touching a removed argument.